# Troubleshooting `/web-setup` in the Claude Code CLI

`/web-setup` connects GitHub for Claude Code cloud sessions by sending your GitHub CLI (`gh`) token to your Claude account.

**You typed it in your shell.** The command belongs to the Claude Code CLI. Start `claude`, then enter `/web-setup` at its prompt.

**"Not signed in to Claude. Run /login first."** The CLI has no valid claude.ai sign-in, possibly because an earlier one expired. Run `/login`, sign in with your claude.ai account, and retry `/web-setup`.

**A warning about the `workflow` scope.** Continuing is allowed, but GitHub can refuse some pushes made with that token, for instance ones that edit GitHub Actions workflow files. Add the scope from your shell, then repeat `/web-setup`:

```bash
gh auth refresh -s workflow
```

**`No commands match "/web-setup"`, `Unknown command: /web-setup`, or a note that it's unavailable.** The command is hidden. Most often you're authenticated with an API key or a third-party provider. Remove any credential that outranks a `/login` sign-in, restart Claude Code, and run `/login` with your claude.ai account. On Team and Enterprise plans the command is also hidden until an Owner enables Quick setup, so connect GitHub in the browser meanwhile. An Enterprise organization with Zero Data Retention enabled or the HIPAA configuration applied hides it too.

**`Cloud sessions are disabled by your organization's policy`.** The organization's `allow_remote_sessions` policy is off, which hides the command. Before v2.1.268, this situation returned `Unknown command: /web-setup` instead.